**`.mcp.json` for the Claude Agent SDK**

`.mcp.json` is a config file at the project root that adds Model Context Protocol (MCP) servers to the Claude Agent SDK through a top-level `mcpServers` object. It loads when the `project` setting source is enabled, which is the case for default `query()` options. Anyone who sets `settingSources` explicitly must include `"project"` for the file to load. Replace `/Users/me/projects` below with a directory on your machine.

```json
{
  "mcpServers": {
    "filesystem": {
      "command": "npx",
      "args": ["-y", "@modelcontextprotocol/server-filesystem", "/Users/me/projects"]
    }
  }
}
```